Silence is what puzzles the maker of a crossword-construction assistant. He set `prefix_mismatch_behavior` to `"error"` on the Claude API, expecting any loss of earlier reasoning to raise an exception. Then a session moved from Claude Fable 5.1 to Claude Fable 5, and nothing was thrown.

Preserved thinking applies two checks to replayed `thinking` blocks. The prefix check catches edits to the earlier conversation, and `"error"` makes those edits loud. The model check asks whether the current model can read the block, and it has no error setting. As of 2026-09-03, an unreadable block is dropped rather than rejected.

To notice the loss on this downgrade, he should look for the report that the API gives for each dropped block when the beta header is on:

```
{"type": "thinking_dropped", "reason": "model_binding_mismatch", "path": ...}
```

Anthropic's Preserved thinking page carries the current rule.